# How to Research Management with the initiating-coverage Workflow

Management Research is Step 3 of Task 1 (Company Research) in the initiating-coverage skill, part of the equity-research plugin in Anthropic's anthropics/financial-services repository. It covers 3-4 key executives and the company's governance.

1. **Choose the leaders.** The CEO and the CFO are always required. Two additional leaders come from the rest of the C-suite, such as the COO or CTO.

2. **Research each person.** Find the executive's LinkedIn profile and review the DEF 14A, the company's proxy statement, for background. Search for press interviews, then note how long the person has been with the company.

3. **Use the private-company sources when the company is private.** Task 1 names LinkedIn as the place to find management bios for a private company. Its other listed sources are the company website and blog, press releases and media coverage, and Crunchbase or PitchBook for funding history.

4. **Write a bio of 300-400 words per executive.** Each bio describes the current role and responsibilities and the last 2-3 prior positions with their companies. It also gives key accomplishments and track record, education and credentials, years of experience in the industry, and time at the current company.

5. **Assess governance.** Describe how the board is composed and how independent it is. Identify the key board members and their backgrounds, record the insider ownership percentage, and set out how executive compensation is structured.

According to the repository's README, its agents draft analyst work product, including research notes, for review by a qualified professional, and they do not make investment recommendations.